**How to approach a literature review with the ToolUniverse integration in Claude**

Research scientists and academics can use ToolUniverse with Claude to automate literature reviews. The same integration also helps them accelerate hypothesis generation, run complex analyses across multiple databases, and scale their research to emerging experimental and AI-human collaboration platforms.

1. **Work in the Claude Desktop App.** ToolUniverse comes as a desktop extension in that app and relies on Claude's ability to use local connectors via a desktop extension.

2. **Pick literature sources to match the need.** Six literature and knowledge bases are available:
   - PubMed is the biomedical literature database.
   - Europe PMC carries open access biomedical literature.
   - Semantic Scholar provides AI-powered literature analysis.
   - OpenAlex is a comprehensive database of scholarly works.
   - Crossref handles DOI registration and metadata.
   - OpenTargets gives insights for systematic drug target selection.

3. **State a hypothesis and ask for evidence.** A request might name a working idea and ask Claude to search PubMed and Europe PMC for papers that bear on it, with Crossref for DOI metadata.

4. **Return as the research develops.** In human-AI collaboration, ToolUniverse supports a continuous loop. Hypotheses lead to information-seeking tool calls, research objectives get executed, and internal models are refined when fresh experimental data or new insights come in. A literature search is one of those information-seeking calls, and it can be repeated when an experiment changes the question.

These literature sources are third-party services, and ToolUniverse accepts no responsibility for their accuracy, completeness or continued availability.